The React best practices skill was the first skill that Andrew Qu, Vercel's Chief of Software, helped build. It began as a "web bible" in which a Vercel web engineer wrote down everything he knew about performance. Publishing it as docs on the blog felt too slow, and an MCP server felt too heavy for what was basically documentation. Skills had come out only a couple of months earlier, so Qu helped rebundle the contents as a skill with nested directories. The announcement drew millions of impressions.